Nothing works reliably for a library systems technician whose agent updates catalog records: big buttons, small icons and menus all get missed. Anthropic's guide "Best practices for computer and browser use with Claude" (May 13, 2026; Opus 4.6, Sonnet 4.6, Haiku 4.5, Opus 4.7) attributes accuracy that is poor across the board to three likely causes: screenshots sent above API limits, 4K+ sources with extreme compression ratios, or a resolution too low to keep critical detail.

The guide suggests pre-downscaling every screenshot to fit the limits and trying 1280x720 as a baseline. If that loses too much, she can switch to `compute_max_api_fit`, which computes the largest resolution within the limits while preserving aspect ratio:

```python
import math

# 1568 for 4.6 family, 2576 for Opus 4.7
MAX_LONG_EDGE = 1568

# 1.15MP for 4.6 family, 3.75MP for Opus 4.7
MAX_PIXELS = 1_150_000

def compute_max_api_fit(native_w: int, native_h: int) -> tuple[int, int]:
    aspect = native_w / native_h
    h_from_pixels = math.sqrt(MAX_PIXELS / aspect)
    w_from_pixels = h_from_pixels * aspect

    if native_w >= native_h:
        w = min(w_from_pixels, MAX_LONG_EDGE)
        h = w / aspect
    else:
        h = min(h_from_pixels, MAX_LONG_EDGE)
        w = h * aspect

    w = min(w, native_w)
    h = min(h, native_h)
    return int(w), int(h)
```